**Palette and decoration limits in the Claude for Manufacturing style**

The "What not to do" list in the Claude for Manufacturing artifact style includes two rules about appearance. Skills are told "Do not invent a new palette per skill," and they are told "Do not add a hero, an illustration, or marketing copy." Both rules sit in `shared/artifact-style.md`, the single visual system shared across the plugin so that every page a skill produces reads as the same product.